A file named `Nvidia_TearSheet_CorpDev_20260220.docx` shows the company, the audience and the date in a fixed order, following the pattern `[CompanyName]_TearSheet_[Audience]_[YYYYMMDD].docx`. Claude builds such a document with docx-js via Node after reading `/mnt/skills/public/docx/SKILL.md` for the creation mechanics, then places it in `/mnt/user-data/outputs/` and presents it to the user. These instructions, including the example filename, make up Step 4 of the tear-sheet skill in the S&P Global plugin within anthropics/financial-services on GitHub.